**How does the Claude API tell whether I'm handing it a link to an image or the image itself?**

It reads `source.type`. Claude vision input in the TypeScript SDK uses a content block with `type: "image"`, and that block's `source` object declares how the picture arrives. The value `"url"` points to an image by its address. The value `"base64"` embeds the encoded image data in the request.

```typescript
// by address
{ type: "image", source: { type: "url", url: "https://example.com/image.png" } }

// embedded data
{ type: "image", source: { type: "base64", media_type: "image/png", data: imageData } }
```

In the second form, `imageData` is a base64 string, for example `fs.readFileSync("image.png").toString("base64")`. Either block goes into the `content` array of a user message passed to `client.messages.create`, and the outer `type: "image"` is the same in both.